**I've heard one way to make eval questions harder is to avoid naming the thing you're asking about. Is that actually recommended?**

Yes, and it is one of several techniques in the sample good questions of Anthropic's mcp-builder evaluation guide. The Project Management MCP example refers to an "initiative focused on improving customer onboarding" instead of giving the project's name. The GitHub and CRM examples require searching and comparing (fork counts, contract values) before a final lookup of a language or an industry. The Issue Tracker example adds more: filtering bugs by date, priority and status, grouping by assignee, calculating resolution rates, interpreting timestamps to determine 48-hour windows, and testing pagination across potentially many bugs.